Several copies of `ssh` have piled up on Natasha's Windows workstation over years of web development, and she can't tell which one Claude Desktop would pick for her staging server.

For SSH remote sessions with the OpenSSH client, she can check the version herself. Signed in as her own user, she opens a Command Prompt window and runs:

```
ssh -V
```

She looks for a version that starts with `OpenSSH_for_Windows_` and is 9.4 or later. If she sees anything else, she runs `ssh.exe -V` in `%SystemRoot%\System32\OpenSSH`, and then in `%ProgramFiles%\OpenSSH`.

The order matches how Claude Desktop searches: it uses the first usable client on the `PATH`, then looks in those two folders in that order. If her administrator has set `sshClientPath`, that program is the one to check instead.